An event ticketing company wants only its box-office agent to reissue tickets. The identity admin, expecting more agents later, drafts one broad rule on the OAuth authorization server that would match anything from the company's agent deployment.

That rule is the real boundary under workload authorization grants, the beta feature of self-hosted Claude Managed Agents in which the server trades a signed grant for a per-agent access token. By default, any caller with a role on the Managed Agents server can create agents and vaults, and so can choose the scope, meaning the access that is requested. The limits are therefore set by the authorization server. A rule wider than one agent admits other agents, including ones created later by any such caller. The admin should have the authorization server allow the box-office agent's ID, plus the ID of each subagent that calls the MCP server, for that MCP server and scope.